The teaser skill of the Investment Banking plugin, found in Anthropic's anthropics/financial-services repository, works through four steps to draft an anonymous one-page company teaser for a sell-side M&A process. Step 1 gathers the inputs. Step 2 builds the teaser's structure. Step 3 is an anonymization check, meant to ensure that the page doesn't inadvertently identify the company. Step 4 produces the output files.